**`diagnoseAudio`, `diagnoseVideo` and `startToDiagnose`**

`diagnoseAudio` and `diagnoseVideo` are the targeted checks in the Zoom Probe SDK, while `startToDiagnose` is its comprehensive network probe. The SDK keeps these two kinds of diagnostic explicitly separate:

```text
Targeted checks:              diagnoseAudio, diagnoseVideo
Comprehensive network probe:  startToDiagnose
```

The partner-built Zoom plugin for Claude, in the GitHub repository anthropics/knowledge-work-plugins, confirmed this separation when its Probe SDK skill validated the sample repository `zoom/probesdk-web`.